**`uv`'s universal lock and tau2-bench**

`uv` builds a universal lock that spans the full `requires-python` range and all optional extras of a project. The τ-bench setup guide of Anthropic's "Picking the Right Model" workshop explains the consequence for Sierra's tau2-bench: a single broken dependency anywhere in `pyproject.toml` breaks `uv sync`, even when it belongs to an extra that would never be installed. The guide calls plain pip much more forgiving and recommends it as the fallback if the `uv` problems become hard to resolve:

```bash
pip install -e .
```